An operations manager at a design studio is gathering material before asking Claude to write voice guidelines. She has a PDF brand book, a slide deck, a few Word files, and meeting records scattered across several tools. Her question is what she needs to convert.

Likely very little. The `/brand-voice:generate-guidelines` command of Tribe AI's Brand Voice plugin for Claude Cowork supports documents in PDF, PowerPoint, Word, Markdown and plain text. For transcripts, it supports four sources: Gong through MCP, Granola through MCP, Notion meeting notes, and manual uploads. Her PDF, her Word files and a PowerPoint deck fit as they are. Meeting records held in Gong or Granola come through their MCP connections, and transcripts kept elsewhere can be uploaded by hand.